**A full pulse run compared with a safety-only run**

`scripts/pulse_compute.py` belongs to the morning-plant-pulse skill in Anthropic's Claude for Manufacturing plugin. Written in standard-library Python and run once per pulse, it recognises each CSV or XLSX export (one table per sheet) by its header and computes all figures for the Operations page, whose own code does no arithmetic. It has two modes.

```
python3 -I ../scripts/pulse_compute.py --exports exports --out pulse-output
python3 -I ../scripts/pulse_compute.py --exports exports --safety-only
```

| | Full run | Safety-only run |
|---|---|---|
| Flag | `--out pulse-output` | `--safety-only`, in place of `--out` |
| Writes files | Yes | Nothing |
| Prints | A short summary and the `safety:` lines | The `safety:` lines |
| Run by | morning-plant-pulse | `daily-production-report` |

The optional flags on the full command are `--day`, `--profile`, `--rates`, `--diagnoses`, `--manifest`, `--run-time` and `--tz`. When `--day` is absent, the engine falls back to the `Production day` in the plant context, then to the latest day that the plan, output and downtime exports all cover, and it reports its choice.

A subtotal that fails to reconcile makes the engine exit 2 and list the failed checks. Nothing it wrote is used after that exit, with one exception: the `safety:` lines it printed.

Those lines supply the wording for the lockout information that leads the page and the reply on every run. In the engine's `pulse_model.json` this is the `lockout` key: `assets` and `down` are the machines to lock out, `always` is the standing lockout line, and `cannot_tell` covers a downtime or maintenance export that is missing, unreadable, empty or possibly not last night's. The inputs differ too. Figures rest on one file per kind of export (the newest, for maintenance), whereas the lockout list reads every downtime, maintenance and output file.